Roofing crews text a scheduling assistant each morning to ask whether it is dry enough to work. It runs on Claude Sonnet 5.5, which returns a 400 error for forced tool use (the `any` and `tool` types of `tool_choice`), yet the developer wants the live lookup to run.

The approach in the Claude Messages API is to leave `tool_choice` at `auto` and ask for the tool by name in the `user` message. This steers Claude without forcing it. Claude Sonnet 5.5 might still answer without the call, so the Python code below checks for a `tool_use` block, the part of a response that requests a tool. Here `tools` holds the `get_weather` definition.

```python
response = client.messages.create(
    model="claude-sonnet-5-5",
    max_tokens=1024,
    tools=tools,
    tool_choice={"type": "auto"},
    messages=[{"role": "user", "content": "What's the weather like in London? Use the get_weather tool in your response."}],
)
called = any(block.type == "tool_use" for block in response.content)
```